Lost reasoning and 400 errors are what preparation should prevent before a Claude API conversation changes models. Reasoning is dropped when the new model can't read the old model's thinking blocks, and greater capability doesn't guarantee that it can. A thinking type the new model doesn't accept causes a 400 error. Changing the system prompt, tools or earlier messages can cause one too on models with preserved thinking, so leave them alone, except when the new model doesn't accept system messages. Those three checks make up the planning for a model switch.